**Q: Last time two quotes looked nearly identical, and then the invoices didn't. One turned out to include shipping and the other didn't. How do I stop that happening again?**

A: State the commercial basis in the quote request yourself. The Claude for Manufacturing plugin's supplier-quote-request skill addresses this in its bid-comparability reference, which says the buyer should name the terms every bid must assume rather than letting each supplier assume its own. The terms it lists are Incoterms or freight basis, packaging, and payment terms. Without them, it warns, one bid comes in delivered and another comes in ex-works, and the difference is invisible until the invoice, which is the situation you ran into.